Kwame, a junior developer, has added a recording button to an Electron app that embeds Zoom meetings. His code triggers the action, but nothing in it finds out whether the action succeeded or failed, and he is unsure what he skipped.

The partner-built Zoom plugin in Anthropic's knowledge-work-plugins repository gives a universal pattern for the Zoom Meeting SDK Electron wrapper in its architecture guide. It has four steps, in this order:

1. Get the service or controller.
2. Register the event callback(s).
3. Invoke the async action.
4. Handle the callback result or error codes.

Kwame did steps 1 and 3 only. The wrapper follows a service + controller + event callback model, so results and error codes come through callbacks. His fix is to register the callback before invoking the action and then handle what it delivers. The same four steps apply to audio, chat and other features.